# Reading LLM gateway logs for Claude Code traffic

The log of an LLM gateway, the service that relays Claude Code requests to a model provider, is a useful place to diagnose developer reports. Two values locate the right entries: the credential identifies the developer, and the `x-claude-code-session-id` header groups requests by session.

**No new entry.** When a developer sees `Not logged in` and the log shows nothing new, Claude Code has no gateway credential in use. A login screen other than the company sign-in screen means the same. Check whether the settings file or variables reached the machine.

**`401`.** The developer may see `Invalid API key`, `Not logged in` or `Please run /login · API Error: 401`. The author of the `401` decides the fix. One written by the gateway calls for fixing the developer key or its header. One from `api.anthropic.com` or the provider's endpoint calls for fixing the gateway's provider credential. If all developers start failing with an upstream `401`, suspect a credential that expired or needs rotation. The provider credential rotates on its own schedule, while developer keys rotate at the gateway, where an `apiKeyHelper` command spares you from redistributing settings.

**`400` after an update.** New Claude Code releases introduce `anthropic-beta` values and request body fields. Forwarding `anthropic-*` headers and bodies verbatim prevents these errors, and testing a release against the gateway before developers receive it catches them early.

**`429`.** Temporary `429` responses, like other transient failures, are retried automatically by Claude Code. Per-key rate limits need to be sized with those retries counted.